**I've got a workflow run going in Claude Managed Agents. The primary stream shows its threads being created, but never the prompts they were given. Am I dropping events?**

You aren't. In Claude Managed Agents (beta), a run thread's prompt is an `agent.thread_message_received` event that stays on that thread's own stream. What does reach the primary stream (`/v1/sessions/{session_id}/events/stream`) is this:

- Each run thread's `session.thread_created`, carrying the run's `workflow_run_id`.
- Its `session.thread_status_running`, `session.thread_status_idle` and `session.thread_status_terminated` events.
- The `workflow_run.*` events.
- The run thread's tool calls that need your client, which the server cross-posts as it does for any child thread.

To see a prompt, read that thread's own events.